In Managed Agents, parallel tool use is always on, so Claude may place more than one tool call in a response. The status is beta, and it applies to all models on three platforms: the Claude API, Claude Platform on AWS, and Claude Models on Google Cloud (Anthropic managed). The Messages API differs, because there the feature is on by default and can be switched off.